Priya has just taken over as engineering manager at a logistics startup, and the only record of who belongs to the company's Claude organization is a spreadsheet that her predecessor updated by hand. She suspects it is months out of date.

The Claude API can give her the list directly. Its List Users endpoint, `GET /v1/organizations/users`, lists the members of the organization:

```bash
curl https://api.anthropic.com/v1/organizations/users \
    -H 'anthropic-version: 2026-10-21' \
    -H "Authorization: Bearer $ANTHROPIC_API_KEY"
```

The members come back in an array named `data`, each with an ID, name, email, role and the date the person joined. Results arrive in pages of 20 unless she sets `limit`, so she checks `has_more` in the response before treating the list as complete.